Deciding whom to contact next is a question that an advisor can put to Claude, getting back a prioritized list of prospects and clients worth reaching out to. With it comes a view of the opportunity pipeline: the standing of opportunities, the stalled ones and those that are close. Orion offers this through the Orion plugin, its link between Claude, the Redtail CRM and Orion Connect portfolio accounting.